A backend developer in a long refactoring session keeps wondering how much material the conversation is carrying at this moment, and she wants a number at the bottom of her terminal. Claude Code's status line fits: it runs a shell script she configures, passes it JSON session data on stdin, and displays what the script prints. The `context_window` object in that JSON describes the live context window as of the most recent API response. Its `total_input_tokens` and `total_output_tokens` fields are combined totals of the tokens currently in the window.

```bash
#!/bin/bash
input=$(cat)
IN=$(echo "$input" | jq -r '.context_window.total_input_tokens')
OUT=$(echo "$input" | jq -r '.context_window.total_output_tokens')
echo "in: $IN out: $OUT"
```

When she opens a new session, both totals read `0`, because no API response has arrived yet.